Wen supervises a warehouse shift. In the shift channel, Claude's replies outside any thread have stalled, and he wants to get them moving without losing the ongoing work.

Some Claude Tag channels have a session of their own, the one Claude works from at the top level, outside any thread. To replace it, Wen posts this at the channel's top level:

```text
@Claude !restart
```

Claude replaces the channel's session, and the fresh session picks up from where the old one left off.

Not every channel has such a session. If Wen runs the same command at the top level of a channel without one, Claude restarts nothing and tells him so in a note only he can see. To reset a particular thread's session, he runs `!restart` inside that thread.